Model requests that would total $50 at standard rates come to $55 in a Claude Managed Agents session whose agent is pinned to US-based infrastructure. The extra cost is the 1.1x US-only inference multiplier, the same one that Claude 4.6 and later models carry on the Messages API. In Managed Agents it takes effect when the agent's model configuration sets `inference_geo` to `"us"`.